**Welcome note for developers joining a CMEK workspace on Claude Platform**

You have been added to a workspace protected by customer-managed encryption keys (CMEK), which means that covered data is encrypted with your organization's key. Here is what you will notice in daily work with the Claude API and the Claude Console.

*Sending content.* Your messages are encrypted with the organization's key, and so is your MCP and tool configuration. Files and attachments get the same protection whether you include them inline with a request or upload them with the Files API.

*Trying prompts.* In the Console's Playground, **History** and **Share** are turned off for this workspace. New prompts and responses aren't saved in the browser, so copy a prompt somewhere else if you want to keep it.

*Choosing a model.* Structured outputs are turned off in CMEK organizations for Claude Fable and Claude Mythos models, and that includes `strict: true` on tools. Other models can use the feature, and whatever it stores at rest is encrypted with the organization's key.

*Filling in user profiles.* Fields such as `name` and `metadata` use Anthropic's key. Keep sensitive personal data out of profile `metadata`.

*Sending feedback.* Ratings and comments that you choose to submit with the Console's **Feedback** option are encrypted with Anthropic's key. The option has no setting that turns it off.

If you have used CMEK on Claude Enterprise, look up coverage again for this workspace, because the two products' coverage is documented separately.